**When the Security posture call errors out, we log every control as "changed". Reasonable?**

No. In the daily comparison of stored Activity Feed activities with Compliance API Security posture results, a failed call is not a change. Mark the organization as not read on that run.

That label applies in two situations. One is a 404, which you get on every run for an organization the endpoint does not serve. The other is an organization whose calls still fail after your retries; pace the calls and handle any 429 Too Many Requests response before giving up.

An unread run is neutral for a pending Look into verdict, the kind that normally needs to appear again on the next run that reads the organization before you act. It does not count as that repeat, and it does not restart the wait.